`ant auth login` saves an OAuth profile that later calls from the Anthropic CLI (`ant`) and the Claude API SDKs pick up automatically. After login, a bare client built with no credentials passed in works, as in this Python line. The profile does not help a script that reads `ANTHROPIC_API_KEY` directly from the environment: that kind of script does not work from the login alone.

```python
client = Anthropic()
```